The retirement of the Claude Sonnet 3.5 models took effect on October 28, 2025. From that day, all requests to these models on the Claude Platform returned an error. Anthropic had announced their deprecation on August 13, 2025, so about two and a half months separated the deprecation notice from the retirement.